A meeting notes service asks Claude Opus 4.7 for a long JSON record of action items, and some records end partway through. Searching for a fix, the developer finds advice about allowing double the room and is about to adopt it.

The service relies on structured outputs, the Claude Platform feature that holds a response to a JSON schema. The matching troubleshooting entry is "The JSON is cut off". Three of its notes describe only models later than Claude 5.5:

- leaving room for twice the output
- output that the response doesn't return
- stopping before the limit

Claude Opus 4.7 falls among the earlier models, defined as Claude Mythos Preview plus every version numbered 5.5 or lower. The developer should set those three notes aside while diagnosing the truncated records, and revisit them after a move to a later model such as Claude Opus 5.6.